**Do we save the post-mortem for the end of our Claude Enterprise rollout?**

You don't have to wait that long. Anthropic's administrator guide suggests considering a brief retrospective at each phase of a Claude Enterprise rollout, rather than a single review at the close. It proposes three questions: What use cases emerged? What barriers remain? What should change for the next phase? The third question feeds what you learned into the next stage. The retrospective sits alongside other feedback loops that the guide recommends for sustaining adoption, such as user surveys and usage analytics reviews.